**Will I have anything on file after accepting Anthropic's BAA on Claude Platform on AWS, or should I take a screenshot?**

You normally get an email. When you accept the Business Associate Agreement (BAA), a step in enabling HIPAA readiness on Claude Platform on AWS, Anthropic emails a record of the acceptance to the address that was entered during account setup. Check which inbox that is, since it may belong to someone else on your team.

There is an exception for customer-managed encryption keys. If any workspace in the organization has one, Anthropic might not email the record. In that case, download the BAA from the **HIPAA compliance** card in the Claude Console after you accept.